**UIDs versus numeric IDs in the Grafana HTTP API**

UIDs are the string identifiers used by newer Grafana endpoints, while older endpoints use numeric IDs. The grafana-api skill in `anthropics/claude-tag-plugins` says to prefer UIDs, since they survive dashboard export/import across instances and numeric IDs don't. Where both exist, for dashboards, folders and datasources, it directs callers to the `uid/` path. It also warns that time units vary by endpoint, among ms epoch, unix seconds and RFC-3339.

```
GET /api/dashboards/uid/{uid}
GET /api/datasources/uid/{uid}
```